**I assumed `--profile admin` just stores a login on the side and leaves my current `ant` profile alone. Right?**

It doesn't. `ant auth login --profile admin --scope org:admin` makes `admin` the active profile. That matters for the Anthropic Terraform provider (beta) on the Claude API, because Managed Agents resources need a credential that acts in one workspace.

Before the admin login, note the profile marked `*`. Afterwards, restore it:

```bash
ant profile list                  # before: note the profile marked *
ant profile activate <profile>    # after: switch back
```

If nothing was marked, or `admin` itself was, activate another workspace login instead. When you have no workspace login at all, create one with `ant auth login --profile default`.